**Troubleshooting: a Claude API Delete File request returns HTTP 400**

*Symptom.* A `DELETE` request to `/v1/files/{file_id}` on the Claude API comes back with status 400 instead of confirming the deletion.

*What success looks like.* A working call returns HTTP 200 with a `DeletedFile` object. Its `id` field is a string holding the deleted file's ID, and its optional `type` field is always `"file_deleted"` for file deletion, which is also the default:

```json
{
  "id": "file_011CNha8iCJcU1wXNR6q4V8w",
  "type": "file_deleted"
}
```

*Where to look.* The status line cannot separate the endpoint's specific errors, because all four of them share HTTP status 400. The distinguishing value is in the response body, at `error.details.error_code`. Read that field and compare it with this list:

| `error.details.error_code` | HTTP status |
|---|---|
| `claude_code_key_creator_not_member` | 400 |
| `cmek_key_disabled` | 400 |
| `cmek_key_network_blocked` | 400 |
| `organization_on_hold` | 400 |

*If none of the four matches.* Delete File, like every method in the Claude API, can also return the general HTTP errors. Error handling that covers only the four codes above misses those cases, so it needs a fallback branch.

*What to record.* A log line that says only "400" hides which of the four codes occurred. Log the file ID from the request path, the HTTP status and the value of `error.details.error_code` when the body contains one. Those three items show which file was targeted and whether the failure was, for example, `cmek_key_network_blocked` or `claude_code_key_creator_not_member`.